The AWS bill for Claude Platform on AWS lists all of the platform's usage as a single line item, measured in Claude Consumption Units (CCUs), the unit used for marketplace invoicing. AWS Cost Explorer likewise presents CCUs in aggregate. A real-time breakdown of costs is available elsewhere, in the Claude Console, which customers of this platform open through the AWS Console.